# Review thread: client ID pasted into the `oid` match of an AKS federation rule

*Context: a worker on Azure Kubernetes Service (AKS) uses Entra Workload Identity to reach the Claude API. An Anthropic federation rule decides which Microsoft Entra tokens can be exchanged for an access token.*

**Author:** The manifests are below. I put the same GUID from the annotation into the rule's `oid` claim.

```yaml
apiVersion: v1
kind: ServiceAccount
metadata:
  name: claude-inference
  namespace: inference
  annotations:
    azure.workload.identity/client-id: <IDENTITY_CLIENT_ID>
---
apiVersion: v1
kind: Pod
metadata:
  name: inference-worker
  namespace: inference
  labels:
    azure.workload.identity/use: "true"
spec:
  serviceAccountName: claude-inference
  containers:
    - name: app
      image: your-registry/inference-worker:latest
```

**Reviewer:** The YAML is right. With the annotated service account and the labeled pod together, the `azure-workload-identity` webhook injects `AZURE_FEDERATED_TOKEN_FILE`, `AZURE_CLIENT_ID` and `AZURE_TENANT_ID`. The rule is wrong. The identity made by `az identity create --resource-group <RESOURCE_GROUP> --name claude-inference-identity --location <LOCATION>` has two IDs. `clientId` feeds the annotation and `AZURE_CLIENT_ID`. `principalId`, the Object ID, is what appears as `oid`.

**Author:** Can I confirm that by decoding the file at `AZURE_FEDERATED_TOKEN_FILE`?

**Reviewer:** No, because the rule never sees that projected token on the Entra-mediated path. From inside a labeled pod, fetch the Entra token that the `client_credentials` exchange returns and decode that one. Expect the shape that managed identity tokens have:

```json
{
  "iss": "https://login.microsoftonline.com/<TENANT_ID>/v2.0",
  "sub": "9f8e7d6c-1a2b-3c4d-5e6f-...",
  "aud": "<APP_ID>",
  "oid": "9f8e7d6c-1a2b-3c4d-5e6f-...",
  "tid": "<TENANT_ID>",
  "azp": "<IDENTITY_CLIENT_ID>",
  "ver": "2.0",
  "exp": 1775527120
}
```

Both `sub` and `oid` hold the object ID. The client ID that you pasted is in `azp`, and `aud` is the client ID of the Claude API audience app registration.

**Author:** Changed `oid` to the `principalId` value.